**Organization settings > Tunnels in claude.ai**

**Organization settings > Tunnels** (https://claude.ai/admin-settings/tunnels) is where an Owner or Primary Owner opens the page for a Claude Enterprise MCP tunnel. On that page, the Owner adds a certificate authority (CA) by supplying `ca.crt` through **Add certificate**. The person who holds the CA files sends the Owner `ca.crt` and keeps the CA key secret.